# Exercise: Predict the JSON Body from a Go Request Struct

This drill trains you to read a request struct in the Anthropic Go SDK (`github.com/anthropics/anthropic-sdk-go/v2`) and say what reaches the Claude API. The SDK follows the `omitzero` semantics that the Go 1.24+ `encoding/json` release introduced. A field's type and struct tag together determine whether its zero value appears in the body or query.

`ExampleParams`, `Point` and `Origin` below are illustrative types. `ID` and `X` are required primitives, `Name` and `Y` are optional primitives, and `Origin` is a struct.

```go
p := anthropic.ExampleParams{
	ID: "id_xxx",
	Point: anthropic.Point{
		X: 0,
		Y: anthropic.Int(0),
	},
	Origin: anthropic.Origin{},
}
```

Decide whether `X`, `Y`, `Name` and `Origin` are serialized, then check the answers.

**`X` is sent as `0`.** Required primitives such as `int64` and `string`, along with required `time.Time` fields, carry `api:"required"` and lack `omitzero`. Nothing strips their zero value.

**`Y` is sent as `0`.** Its type is `param.Opt[T]`, the wrapper used for most optional primitives. Although the tag is `omitzero`, the constructor `anthropic.Int(0)` marks the field as set, so the explicit zero goes out.

**`Name` is absent.** It is also a `param.Opt[T]`, and this code never assigned it. Writing `Name: anthropic.String("...")` would add it.

**`Origin` is absent.** An empty struct literal equals the zero value. Maps, slices, string enums such as `Model`, and every struct other than `time.Time` are tagged `omitzero`, so their zero value is dropped. That holds even when the API requires the field.